`output_config.effort` sets the effort level of a Claude API request, and on Claude Opus 5, Claude Sonnet 5.5, and Claude Haiku 5.5 it has a ceiling while thinking is off. Values up to `high` are accepted. The levels `xhigh` and `max` produce a 400 `invalid_request_error`. Thinking counts as off with `"disabled"` on Claude Opus 5 and Claude Haiku 5.5, and with `"between_tools"` on Claude Sonnet 5.5. Two fixes work: bring effort down to `high` or below, or switch to adaptive thinking. This pair of fields is valid on Claude Opus 5:

```json
{
  "thinking": {"type": "disabled"},
  "output_config": {"effort": "high"}
}
```